When Claude Desktop on 3P is configured for Amazon Bedrock, the administrator can specify which AWS region the Bedrock runtime endpoint uses. A string setting introduced in version 1.2581.0 carries that region. It is separate from the AWS SSO region, which names the IAM Identity Center home region. In the app the runtime setting is called "AWS region", and its key is `inferenceBedrockRegion`.